# Worked example: a 25-minute test suite in a Claude Code `-p` run

A CI job runs Claude Code non-interactively with the `-p` flag and passes the prompt as text. Claude starts a 25-minute test suite in the background, and the suite is cut off with a notice of this form:

```text
Background command "<description>" was stopped after reaching its background time limit
```

**Why it stopped.** Unattended sessions put a time limit on background commands, counted from the moment a command enters the background. A command started there gets 30 minutes, or the `timeout` Claude passes with `run_in_background`, capped at 2 hours. A foreground command moved at its timeout gets 30 minutes from the move, or the unused part of a `timeout` requested past the foreground ceiling when that is longer, also capped at 2 hours. This run passes its prompt as text and not with `--input-format stream-json`, so both defaults drop to 10 minutes.

**Fixes.** Claude can restart the suite with a longer `timeout`. To raise the default itself, set `BASH_DEFAULT_TIMEOUT_MS` above `600000` milliseconds:

```bash
export BASH_DEFAULT_TIMEOUT_MS=1800000
claude -p "Run the full test suite and summarize the failures"
```

This variable changes foreground timeouts too, as does `BASH_MAX_TIMEOUT_MS`, which lifts the 2-hour maximum when set above `7200000`. Where the 30-minute default applies, `BASH_DEFAULT_BACKGROUND_TIMEOUT_MS` above `1800000` raises it and leaves foreground timeouts alone. It needs Claude Code v2.1.336 or later, and going past 2 hours also takes a raised maximum.

**At the end of the run.** Claude Code can wait after the result for a command that the main conversation started. Commands that a background subagent started are stopped when the `-p` run exits.